**Which `tool_choice` values are compatible with extended thinking?**

*Getting this from the Claude API and not sure what counts as "forces":*

```text
Thinking may not be enabled when tool_choice forces tool use.
```

Two settings count as forcing: `any`, and a specific tool given by name. If a request enables extended thinking (a fixed budget through `budget_tokens`) and uses either of them, the Claude API answers with this 400 `invalid_request_error`. The values that work alongside extended thinking are `auto` and `none`, so change `tool_choice` to one of those and the error clears. Adjusting the budget or `max_tokens` won't help here, since the conflict is between thinking being enabled and tool use being forced.